**The Artifacts page in Claude**

An artifact is a piece of work, such as a document, slide deck or design, that Claude builds and keeps open alongside a conversation. Every plan, Free included, lets a user ask for one and make Claude Docs, Claude Slides and Claude Design.

An artifact can begin in four places: on the web, in the desktop app, in the mobile app or in Claude Code. The starting point does not affect where it is kept. Claude saves everything a user makes on the Artifacts page, found in the sidebar, and each item can be opened again from any device. A deck begun in the desktop app at the office is therefore available later from a phone, and work started in Claude Code is listed alongside work started on the web.

Opening is one activity and editing is another. In the mobile app, the kinds a user can edit are docs, decks and designs, which are also the three kinds included on every plan.

The page serves as a starting point as well as an archive. Under Make something new, the user picks the kind of artifact wanted and starts a new one from there. This is an alternative to asking in a conversation, where the user either names a kind or describes the work and lets Claude choose what fits the task.